**Q: Does an admin have to approve every customization that members build in Claude Enterprise?**

That's a governance choice, and it can differ by group. In Claude Academy's Claude Enterprise example, the company Pluto uses two approaches. Most groups follow "open build, reviewed spread," which means members build freely and share within their group, with a reviewer for anything that goes beyond the group. This lets Pluto's four ordinary business units spread what works.

The regulated Payments & Trust function is approve-first instead. Pluto's rollout objective rules out any security escalation from that function, and approve-first review keeps its customizations from becoming that escalation. The stricter review therefore covers one function, while the rest of the company keeps building freely.